Code execution is a High-concern indicator in the enterprise risk tier assessment for Agent Skills. It refers to scripts in the Skill directory, matching `*.py`, `*.sh` or `*.js`. The rating is High because those scripts run with full environment access. The review checklist handles this risk with a direct test: before the Skill is deployed, run its scripts in a sandboxed environment and confirm that the outputs align with the Skill's description.